**Verification checklist for Zoom Team Chat setup**

The verification checklist in the Zoom plugin's team-chat environment setup guide lists what to confirm before development begins. The app should be a General App (OAuth), not Server-to-Server, with an appropriate App Management Type. Its OAuth redirect URL should be configured and URLs added to the OAuth allow lists. All required scopes should be added, all required credentials obtained, a `.env` file created with them, and the app successfully added to the account. Chatbots also need Team Chat enabled in the Surface tab and Team Chat Subscription configured.